**Quick one: summarizing a PDF report with the Claude API in Java. Is a title required, and where does my instruction go?**

The title is optional, so `.title(...)` can be dropped from the `DocumentBlockParam` builder. Your instruction travels in the same user message as the PDF, as a second content block:

```java
DocumentBlockParam doc = DocumentBlockParam.builder()
    .source(Base64PdfSource.builder().data(base64String).build())
    .title("My Document")        // optional
    .build();
```

```java
.addUserMessageOfContentBlockParams(List.of(
    ContentBlockParam.ofDocument(doc),
    ContentBlockParam.ofText(TextBlockParam.builder().text("Summarize this").build())))
```

The second snippet belongs on the non-beta `MessageCreateParams` builder of the Claude Java SDK. `ofDocument` wraps the PDF block and `ofText` wraps the instruction, which gives both list items the `ContentBlockParam` type.